In the Claude marketplace plugin Microsoft Ads Skills by PaidSync.ai, `microsoft-results-recap` is the reporting skill. It writes a recap in plain words of Microsoft Advertising (Bing Ads) results for either a week or a month. The recap reports spend, clicks, conversions, cost per conversion and revenue, and it sets those figures against target and against the period before.